**A bulk load of tag values stops partway**

Imagine loading a long series of values into one tag key's list through the Claude Admin API's project tags beta, until a request comes back with status `400`. Lists have a limit on how many values can be active, and this one may have hit it. The way forward runs through an owner, who can archive values in claude.ai. The error code that confirms this diagnosis is `too_many_listed_tag_values`.